**Q: I'm building my first MCP server in Python so that Claude can use my tools. Do I really have to write out a JSON schema for every tool by hand?**

No. The official MCP Python SDK writes the schemas for you. You define each tool as a Python function and put a decorator above it. From that, the SDK generates the complete tool schema, which is the description Claude needs to understand when to use the tool and how to call it. In version 1 of the SDK (installed as `"mcp[cli]<2"`), it looks like this:

```python
from mcp.server.fastmcp import FastMCP
from pydantic import Field

mcp = FastMCP("DocumentMCP", log_level="ERROR")

@mcp.tool(
    name="add_ints",
    description="Add two integers together",
)
def tool_fn(
    a=Field(description="First number to add"),
    b=Field(description="Second number to add"),
) -> int:
    return a + b
```

Version 2 renamed `FastMCP` to `MCPServer`, so the first import fails there.